Connect token replacement on a Claude Enterprise MCP tunnel is a two-role job. The Owner (Owner or Primary Owner) creates a token under **Connect tokens** on the tunnel's page in claude.ai for each cluster or host that used the leaked token, and sends it through your secrets manager. The engineer who runs the tunnel stack deploys each one. If the tunnel's certificate authority (CA) was revoked, replace that CA after the new tokens are deployed.